The Audible connector for Claude shows exactly one entry under the Tools heading of its Claude marketplace listing, and that entry is named Recommend. No other tool appears there. The connector as a whole is described as a way to get audiobook recommendations and previews from Audible, with requests made by genre, mood, topic or anything else.